**Add custom connector… and Verify connector in Claude Tag**

**Add custom connector…** registers an MCP server by URL when neither Claude Tag's connector list nor the MCP picker shows it. After clicking **Add** on the **Claude's connectors** tab, an admin selects **Custom connector** and sets **Credential type** to **MCP Connector**. If the picker lists the server, the admin chooses it there. Otherwise the admin selects **Add custom connector…**, enters the server's URL, and clicks **Verify connector**, which also puts the server on the organization's **Connectors** page. Should **Register anyway** appear, check the URL before clicking it.